**Q: How does Claude know what layout to use for the meeting prep document in the Claude for Financial Advisors plugin? Is it made up fresh each time?**

The layout comes from a template. The plugin's pre-meeting skill, which builds a client review prep doc for an advisor, tells Claude to read `templates/pre-meeting-template.md` in the skill's own folder before writing anything in the doc. That file is the document skeleton. Claude is instructed to keep its section headings and its line labels exactly as they are written there, and then to fill in every section from the data gathered for the household.